Clicking through settings screens doesn't suit the platform team at a parcel tracking startup. They have many Claude Platform workspaces writing to one Amazon S3 bucket, and they want a script that moves them all to a new bucket.

The Admin API supports this for customer-owned storage with Enterprise Frontier Safeguards (EFS), which is in beta. After creating the new bucket in a CloudFormation stack or Terraform folder of its own, the script registers the bucket and then activates it. For each workspace that uses the old bucket, it sends the attach request with the new bucket's ID.

The script also needs to look at `transcripts_storage`, a field under the workspace's `inference_data_privacy`. Where that field names the old bucket, the same attach request sets it to the new bucket's ID. The old bucket isn't detached first. It and Anthropic's access to it remain in place, because the move is not immediate.